Approval status and the eligibility list both need continued attention from a platform offering Enterprise Frontier Safeguards (EFS) on Amazon Bedrock. A platform here is a company that serves Claude to its own end customers. To keep access working, it tracks the approval status of every end customer. It also relies on Anthropic's newest eligibility list whenever the end customer is a new one.